**Q: Messages API, `web_fetch`. Where does the site blocklist go?**

Put it on the tool itself, inside the request. In the Claude Messages API, you set `blocked_domains` on the `web_fetch` tool that your request includes, and the tool can never reach the hosts in that list. If naming the permitted sites is easier, set `allowed_domains` there instead, which limits the tool to only those hosts. The `web_search` tool accepts the same two fields in the same way.

This request-level placement is specific to the Messages API, where web domain restrictions have Available status for all models and no beta header is listed as required. Managed Agents puts the same fields on the agent toolset instead.